**Two models stitched together by hand**

To build warehouse shift rosters, a developer runs a quick Claude model for the bulk of the work. When a roster gets tangled, home-made code stops the run, copies the state into a request to a stronger model, and pastes the advice back. The plumbing is fragile, and the code has to guess when help is needed.

Claude Platform's advisor tool covers this pattern. It involves two roles. The executor is the faster model, and it does the generation. The advisor is the more capable model, which the executor can consult mid-generation for a plan or a course correction.

For the roster builder, the quick model becomes the executor and the stronger model becomes the advisor. The executor can get a plan for covering the week, or a correction when its assignments conflict, and then continue writing the roster itself.